Other types of metadata and content enhancements were the intended targets of a playbook still in development when Anthropic's case study was written. The playbook grew out of experience generating metadata, including document descriptions, with Claude for user-uploaded content. The company putting it together, while refining and expanding its use of AI-generated metadata, was Scribd, Inc., which operates Scribd and Slideshare.